Elena's MCP server looks up the header `Mcp-Method` by exact spelling. One client's requests arrive with `mcp-method` in lowercase, and her server reports the header as missing. She considers lowercasing everything, names and values alike.

Only half of that plan fits the Model Context Protocol (MCP) Streamable HTTP transport, version 2026-07-28. Header names, which RFC 9110 calls "field names", are case-insensitive, and both clients and servers MUST compare them case-insensitively. These two lines therefore name the same header:

```http
Mcp-Method: tools/call
mcp-method: tools/call
```

Header values follow the opposite rule and are case-sensitive. A method name is one example: `tools/call` and `Tools/Call` are different values. Elena switches to a lookup that ignores case for header names, and she leaves the values exactly as received when comparing them.